`/add-commerce-flow <flow>` is one of four commands in commerce-builder, Anthropic's Claude Code plugin in the anthropics/commerce-agents repository. It takes the name of a flow and adds that one shopping or merchant flow to an agent that already exists. Three things happen when it runs: it copies the flow's skill, it wires the tools that the flow calls, and it authors the flow's first eval cases.